`max_tokens` guidance for on-demand compaction starts at 16,000. In this Claude API beta (`compact-2026-09-04`), the server writes a summary of earlier messages, and a limit that is too low cuts it off so that no `compaction` block is returned. Streamed requests at high effort levels call for more: 64,000 at `xhigh` effort, and the model's output limit at `max` effort.

```json
"max_tokens": 16000,
"compaction": {"type": "summarize"}
```